**Final result after all output was sent (async tools, Claude API)**

A final result is the `tool_result` that ends an async tool call, a call whose work continues past its first result. Sometimes an earlier `running` result has already delivered the last of the output. The final result should still carry a short `content` string:

```json
{
  "type": "tool_result",
  "tool_use_id": "toolu_01",
  "content": "Job 12 has finished.",
  "status": "completed"
}
```

The Claude API does accept a `completed` result without `content`. The risk is that Claude might then call the `wait` tool for more output.